**The lowest effort cap wins in Claude Code**

You can hold a Claude Code session to a lower effort cap than your organization's managed settings allow. On Claude Code v2.1.267 or later, Claude Code compares the caps from every scope and uses the lowest, so a value in user, project or local settings, or one passed with `--settings`, takes effect when it sits below the managed cap. If sessions are capped lower than the managed value suggests, check each scope for the `maxEffortLevel` key.